Searching meeting transcripts, drawing key insights out of summaries and keeping track of action items are three tasks that one Claude marketplace listing says a user can handle by asking in everyday language. The listing's explanation is that the product links Claude with the user's "meeting ecosystem," after which natural-language queries reach that material. The product making this claim is Fellow.ai.